**"Error: command did not finish within 30 seconds": where the text goes**

"Error: command did not finish within 30 seconds" is an example timeout message for the Claude API bash tool. The application places it in the `content` of a `tool_result` block, the block that answers Claude's `tool_use` request, and sends that block in a `user` message. Setting `is_error` to `true` marks the tool call as failed.

```json
{
  "role": "user",
  "content": [
    {
      "type": "tool_result",
      "tool_use_id": "toolu_01A09q90qw90lq917835lq9",
      "content": "Error: command did not finish within 30 seconds",
      "is_error": true
    }
  ]
}
```